Moving a Python application from the `Anthropic` client to its async counterpart affects any middleware, the functions that run before a request is sent and after its response arrives. Synchronous functions are not accepted there. Each one has to be declared with `async def`, has to forward the request using `await call_next(request)`, and uses the types `AsyncCallNext` and `AsyncAPIResponse`. The Anthropic Python SDK client with this async-only rule is `AsyncAnthropic`.